**Checking my memory: the Arctic Frost theme in theme-factory sticks to DejaVu Sans throughout, with bold for the headings. Correct?**

Yes. Arctic Frost sets headers in DejaVu Sans Bold and body text in DejaVu Sans. Those are the only two typography entries in the theme's file, `skills/theme-factory/themes/arctic-frost.md`, part of the theme-factory skill in Anthropic's anthropics/skills GitHub repository:

```markdown
## Typography

- **Headers**: DejaVu Sans Bold
- **Body Text**: DejaVu Sans
```

The theme pairs no second typeface with DejaVu Sans. In its typography, the bold weight is what separates a header from the running text.